**Connectors for a daily briefing in Claude Cowork**

A connector lets Claude work directly with one of the user's tools. For a daily briefing in Claude Cowork, the user adds a connector for each tool they want Claude to use; Calendar, Slack and Gmail are the tools in Claude Academy's "Daily bookends" example. Claude is more powerful with this direct access to the user's systems, and permissions and access stay under the user's control.